Every article made sense while Tomás was reading it. Now, fifteen articles into his history thesis on postwar housing, he cannot say which historians extend an earlier argument, which ones contradict it, or what each school quietly assumes. Rereading his summaries one at a time does not help, because the problem is the whole rather than the parts.

This is the moment when an inline literature map from Claude is useful. Claude draws the shape of the debate within the conversation: papers clustered by claim, tension lines where camps disagree, and a panel per cluster on what it is missing. Tomás attaches the articles or his notes and tells Claude that he has lost the thread and wants to see which papers build on each other and which talk past each other. The map is one interpretation, which he compares with his own.